Public Holdings is a connector listed in the plugins section of the Claude marketplace. It brings a user's Public investment portfolio directly into Claude, so the portfolio can be viewed from within Claude itself. The listing summarizes the connector with the tagline "View your Public portfolio, market data and preflight trades" and offers an "Add to Claude" link.